When an agent's tool executes a command or changes a file, that work happens in a container, a VM, or another isolated workspace, which Claude Managed Agents calls a sandbox. Answering API requests, driving the agent loop, and keeping agents, sessions, and session history in storage belong to a different part, called the service. These are the two parts of the product that can be hosted by a customer instead of Anthropic.